**Early breaks and their weight in preserved-thinking triage**

An early break is a history edit that invalidates a conversation's `thinking` blocks near its start. On Claude API models with preserved thinking, such as Claude Fable 5.1 and Claude Haiku 5.5, an edit to an earlier turn invalidates every thinking block after it, so more blocks are lost the sooner the break lands. Priority follows from this. A cause that hits all conversations at turn 2 is repaired ahead of a cause that reaches only one conversation in ten, and only at turn 30.